**What prompt-writing techniques does the Claude Academy Bedrock course teach?**

Claude with Amazon Bedrock has a section named "Prompt engineering". After an opening lesson of the same name, it devotes one lesson to each of four techniques:

- being clear and direct
- being specific
- structuring prompts with XML tags
- providing examples

The section ends with a quiz on prompt engineering. It comes right after "Prompt evaluations", which covers test datasets and grading, so the course teaches you how to test a prompt before it teaches these four ways of writing one. "Tool use" is the section that follows.